Someone with a long video who wants ready-to-post short clips, and who wants to make them without leaving Claude, is the user that one Claude marketplace plugin addresses. That plugin is OpusClip. Its marketplace page, claude.com/marketplace/plugins/opusclip, describes it as turning long videos into short clips "right inside Claude" and gives it the tagline "Turn long videos into viral short clips."